Writes to Salesforce from Anthropic's small-business plugin are limited in three ways when the `crm-autopilot` skill is running. A write happens only once the owner has approved that specific write. It is carried out as the signed-in user, with whatever access that user holds. And deletion is unavailable, because the Headless 360 server offers no operation for it. The tool that performs the approved write is `dispatch`, while all reads go through its counterpart `dispatch_readonly`.